A facilitator should have their own fluency with the 4D Framework, which covers Delegation, Description, Discernment, and Diligence, before walking other teachers through it. That reasoning is behind the advice to take AI Fluency for pK–12 Educators first. The step is recommended for anyone planning to facilitate the workshop from Claude Academy's AI Fluency for pK-12 Train the Trainer course.